# Troubleshooting: deleting a service account's workspace membership

These entries cover the Claude API call `DELETE /v1/organizations/workspaces/{workspace_id}/service_accounts/{service_account_id}`, named Delete Service Account Workspace Member.

**The call returned 200, yet the service account still belongs to the workspace.**
Check whether the target is the default workspace. A service account's membership there can be implicit. Deleting that implicit membership is a no-op: the API answers 200 and the membership persists. For this reason the status code alone is not proof that the service account has left.

**An explicit default-workspace membership was deleted, and the account now has the `workspace_user` membership.**
This is the expected result. When a service account has an explicit membership row in the default workspace, deleting that row makes it fall back to the implicit `workspace_user` membership. The account is not removed from the default workspace.

**The call returned 400.**
Find out whether the workspace is archived. The endpoint responds with 400 for archived workspaces.

**The call returned 403.**
Open the response body and read `error.details.error_code`. The endpoint lists one code of its own, `sandbox_egress_restricted`, which comes with HTTP status 403. The general HTTP errors that any Claude API method can produce are possible as well, so read the body before deciding on a cause.

**The request was sent with an Admin API key.**
Admin API keys are not accepted on this endpoint. Replace the key with an OAuth access token that has the `org:admin` scope and send the request again.